The `agent` field of a Claude Managed Agents session on Amazon Bedrock (beta) holds the session's own copy of its agent, typed `BetaManagedAgentsBedrockSessionAgent`. The copy includes `id`, `name`, `description`, `model`, `system` (the system prompt), `mcp_servers`, `skills`, `tools`, `multiagent` and `version`. `version` is the version of the agent that the session was created from. `description` and `system` are null when unset.